**Resuming work for a paused Managed Agents session after a restart**

After a restart, your application needs to learn which custom tool calls a paused Claude Managed Agents session is still waiting on. The answer sits in the newest idle event: read `stop_reason.event_ids` on the latest `session.status_idle`. Not every listed call should run. If its thread terminated, or a result you never sent is already there, skip it. Sessions that use async tools need extra care, because a waiting call might be absent from that event.